**Q: Okay, so the WorkOS connector covers 300+ operations, and there's no way I'm memorizing all those. Am I right that Claude can work out which one I need without me naming it?**

Yes. With the WorkOS connector, Claude can list the supported WorkOS operations along with their inputs, and then pick the right one for your request. You state the goal in plain language, for example auditing a user's memberships or updating an organization, and Claude can choose from the operations available. The same ability lets you discover what the connector supports by asking Claude for that list. If the operation it picks is destructive or billing-sensitive, it requires your explicit confirmation before it runs.